**Our Helm-installed, self-hosted Claude Managed Agents stack is coming up on a year old, and I gather the environment key runs out. What exactly do I run to get a fresh one?**

For the key that the Helm charts created, change to the top directory of the archive for the release that you have installed, and run these two commands:

```bash
helm upgrade cma-server kubernetes/server/chart --namespace cma-server -f cma-server-values.yaml --wait
kubectl -n cma rollout restart deployment/cma-dispatcher
```

Timing matters: run the pair at least once during the key's final 60 days. The first command stores a new key in the Secret when the current one is inside that window. The second restarts the dispatcher, the component that polls the server for work, so that it reads the new key.